**Decision guide: does the AWS Amplify plugin fit the project?**

AWS Amplify is a plugin on the Claude marketplace (claude.com/marketplace/plugins/aws-amplify). Four questions help match a project against what its listing states.

**1. Is the goal to put a website or web app on AWS?** That is the plugin's headline purpose, which it serves with AWS Amplify Gen 3. The included skill, named `aws-amplify`, describes AWS Amplify as the default for deploying or hosting any website or web app on AWS.

**2. Does the request resemble the skill's triggers?** The description of `aws-amplify` lists the requests it triggers on, including "deploy to AWS" and "host my app or site on AWS". A project written with Next.js, Nuxt, SvelteKit, Astro, React, Vue or Vite uses a technology that the trigger list mentions by name.

**3. Is the project already on Amplify Gen 2?** An existing Gen 2 project remains in scope. Although the listing leads with Gen 3, it says that the plugin "Also covers existing Amplify Gen 2 projects."

**4. Is the work to build a full-stack app with Gen 2?** For this case the listing describes guided workflows in five areas: authentication, data models, storage, GraphQL APIs and Lambda functions. A team adding storage and a GraphQL API to a Gen 2 app, for example, would be working in two of those five areas.

Questions 1 and 2 concern deployment and hosting, where the listing names Gen 3, and questions 3 and 4 concern what it says about Gen 2.